**One mechanism per tool for mid-run changes**

When a tool such as `query_database` is added or removed during a run of the Anthropic TypeScript SDK's `BetaToolRunner`, pick a single way of managing it. If you control that tool through `addTools()` and `removeTools()`, which need the `inline-tools-2026-09-15` beta, don't also write blocks for it by hand. If you append the blocks yourself, leave those methods out for that tool. The hand-written blocks in question are `tool_addition` and `tool_removal`.